**When to use pre-configured OAuth credentials in Claude Code**

Some auth servers do not support dynamic client registration, and some services turn away sign-ins from Claude Code. Pre-configured OAuth credentials are the approach recommended for both situations. A user can recognize them from what Claude Code prints: `Incompatible auth server: does not support dynamic client registration` in the first, and `This service doesn't accept sign-ins from Claude Code` in the second.